You can still get the outcome of a long MCP (Model Context Protocol) server job that completed while you were out of the Claude Code session, so long as the server still knows the job. Don't rename the server or alter its connection settings in the meantime. Go back interactively to the session holding the MCP task, provided it isn't running in the background, and tracking picks up again after the server connects. The commands for returning are `/resume`, `claude --continue` and `claude --resume`.